**Q: Need the list of MCP connectors and endpoints for Brand Voice.**

Tribe AI's Brand Voice plugin for Claude Cowork uses seven MCP connectors, the server connections through which it reaches outside platforms. Their URLs are as follows:

- Notion: `https://mcp.notion.com/mcp`
- Atlassian: `https://mcp.atlassian.com/v1/mcp`
- Box: `https://mcp.box.com`
- Microsoft 365: `https://microsoft365.mcp.claude.com/mcp`
- Figma: `https://mcp.figma.com/mcp`
- Gong: `https://mcp.gong.io/mcp`
- Granola: `https://mcp.granola.ai/mcp`

The Box URL has no `/mcp` path, and the Atlassian URL includes `/v1`. Google Drive and Slack do not appear in this list because the plugin uses them as native Claude integrations, which need no MCP connector install.